**I posted my custom tool result, then saw a result event with the matching call ID on the stream. That proves mine was the one recorded, doesn't it? Claude Managed Agents, async tools on.**

It doesn't prove that. With async tools in Claude Managed Agents (beta), where the agent keeps working while calls are open, the server and scripts can also write `user.custom_tool_result`. For a result that appears after you send yours, the call ID doesn't show who wrote it.

The opposite order is conclusive: a result that appears before you send yours isn't yours. Counting won't settle the ambiguous case, because a call has at most one result event on the stream of the thread that made the call.